`GetMeetingChatController()` is a method of `IMeetingService` in the Zoom Meeting SDK for Windows. It returns an `IMeetingChatController`, the object that provides the meeting chat API. The chat example in the Zoom plugin for Claude (anthropics/knowledge-work-plugins) calls it on an `IMeetingService*` named `meetingService` and stores the result in a global pointer:

```cpp
IMeetingChatController* g_chatController = nullptr;

g_chatController = meetingService->GetMeetingChatController();
```